**Changing tunnel configuration for one server without breaking the rest**

An adjustment made for a newly routed MCP server also reaches every other server on the same Claude Enterprise MCP tunnel, so preserve the values those servers depend on. If an `upstream` key is already present, add beneath it instead of writing a second one. Treat each dot in a name as one level of nesting, as in this Docker Compose `config/mcp-proxy.yaml` fragment for `upstream.tls.include_system_cas`:

```yaml
upstream:
  tls:
    include_system_cas: true
```

These shared values are the proxy settings, found under `gateway.config` when using chart values.